A site reliability engineer runs an OpenTelemetry collector for her company's internal tools. She would like traces from Claude Desktop to arrive there too, so she can look at them next to everything else she monitors.

Claude Desktop's managed configuration gained a switch for this in v1.22209.0 (2026-07-16): the boolean MDM key `otlpTracesEnabled`, labeled "Export traces". It was marked beta at that release. Installs older than v1.22209.0 predate the key, so she should check versions across the fleet first.

For plist or registry deployment through device management, she sets `otlpTracesEnabled` to `true`. For a local configuration file or bootstrap remote configuration, the same setting sits in the `otlp` object under the shorter name `tracesEnabled`:

```json
{
  "otlp": {
    "tracesEnabled": true
  }
}
```